The Revealed connector, which brings account and signal data for healthcare and life sciences sales teams into Claude, provides 14 tools. Its Claude marketplace listing gives them in this order:

- `get_account`
- `get_account_brief`
- `get_company_signal`
- `get_company_signals_by_tag`
- `get_person`
- `list_accounts`
- `list_people`
- `list_personas`
- `list_tracked_signals`
- `mcp_status`
- `plan_usage`
- `recent_changes`
- `recommended_actions`
- `top_actions`